# Troubleshooting: An MCP Authorization Discord Channel Is Read-Only

**Symptom.** A channel whose name starts with `#auth-wg-`, or the channel `#enterprise-managed-auth-ig`, can be read but accepts no new messages.

**Cause.** The Model Context Protocol (MCP) Authorization Interest Group, first chartered on 2026-06-02, was re-chartered on 2026-08-17 as the single venue and channel for authorization work. The `#auth-wg-*` channels and the Enterprise-Managed Authorization (EMA) Interest Group were folded in, and their channels were archived.

**Fix.** Move to `#auth-ig` and use the thread that took over your topic.

| Archived channel | State at consolidation | Where the topic lives now |
| - | - | - |
| `#auth-wg-tool-scopes` | Active | An `#auth-ig` thread |
| `#auth-wg-fine-grained-authz` | Active | The SEP-2643 / fine-grained authorization thread |
| `#enterprise-managed-auth-ig` | Active | The EMA interop thread and deployment-report slots on the Auth IG Call |
| `#auth-wg-profiles` | Completed | The DPoP and Workload Identity Federation threads |
| `#auth-wg-client-registration` | Completed | Threads as needed |
| `#auth-wg-mixup-protection` | Completed | Threads as needed |
| `#auth-wg-improve-devx` | Dormant | Threads as needed |

**Matching a subject to a thread.** Per-tool scope advertisement, step-up authorization and client-side scope accumulation were the tool scopes topics. Rich Authorization Requests (RFC 9396), structured denials and remediation hints belong to fine-grained authorization. Interoperability of the EMA extension across identity provider, client and authorization server goes to the EMA interop thread, and EMA implementers present their progress on the call instead of in a standing separate group.